**Q: Don't lots of safeguards just slow agent adoption down? I'd guess a fast-moving company like Ramp keeps them minimal.**

Ramp's CTO describes the reverse. Rahul Sengottuvelu said in an Office Hours conversation with Boris Cherny, creator of Claude Code, that Ramp had tried to implement safeguards at various levels of the stack, had put in many layers of defense and would continue to do so. In his account, the number of layers is part of what allows Ramp to move faster and to give its agents more agency and more access. He summed up the principle this way: at every part of the stack, Ramp had done everything it could "to give the model what it needs, but nothing more."